Hana maintains a plugin that already has several agents, and her newest one must fit alongside them and speak in the team's terse house style. She asks whether a Claude-generated draft is the final product. The AI-Assisted Agent Generation Template in the plugin-dev plugin for Claude Code (anthropics/claude-plugins-official) recommends combining both methods: "Start with generation, then refine manually for best results." It lists five situations that call for editing a generated agent by hand: when very specific project patterns are needed, when custom tool combinations are required, when a unique persona or style is wanted, when the agent is being integrated with existing agents, and when precise triggering conditions are needed. Hana's case matches two of them, integration and style. She generates the draft first, saves it as `agents/[identifier].md` using the identifier Claude returned, and then edits that file herself.